**Does deleting a workspace member return an empty response?**

I wrote my client expecting nothing back from the DELETE, but the Claude API sends JSON. Which fields should I parse?

**Answer:** Expect a small object. When the Claude API's beta Delete Workspace Member endpoint (`DELETE /v1/organizations/workspaces/{workspace_id}/members/{user_id}`) succeeds, it returns three fields:

- `type`, the deleted object type, which is always `"workspace_member_deleted"` here
- `user_id`, a string
- `workspace_id`, a string

A 200 response looks like this:

```json
{
  "type": "workspace_member_deleted",
  "user_id": "user_01WxYzAbCdEfGhJkMnPqRsTu",
  "workspace_id": "wrkspc_01AbCdEfGhJkLmNpQrStUvWx"
}
```

Define your response type with those three fields. The two IDs tell you which user and which workspace the deletion concerned, which is handy for a log line.